**Worked example: when the now-sdk skill applies**

The now-sdk skill ships in ServiceNow SDK, a Claude marketplace plugin for creating, editing, and deploying ServiceNow applications with the Fluent SDK through Claude. The skill's description says to use it whenever the user mentions fluent, ServiceNow, or the now-sdk, or when the user prompts for edits within a fluent application. It also gives a test for recognizing a fluent application: a file named `now.config.json` sits at the project root. Three requests show how these conditions work.

*Request 1.* A developer writes, "Help me create a new ServiceNow application." The message names ServiceNow, so the mention condition is met. Nothing about the project needs to be checked, because the two conditions are alternatives.

*Request 2.* A developer writes, "How do I deploy this with the now-sdk?" Here the now-sdk is named directly, which again satisfies the mention condition. A message that used the word fluent would qualify in the same way.

*Request 3.* A developer writes only, "Make this edit," and uses none of the three terms. The answer now depends on the project. If `now.config.json` is present at its root, the skill's description treats the project as a fluent application, and a request for edits within it calls for now-sdk.

The plugin's listing is at claude.com/marketplace/plugins/servicenow-sdk.